Some MCP tools return images as part of their results. For Claude to receive those images through the MCP connector, the request sends the beta header `mcp-client-2026-11-21`. An application looking for them in the response finds them inside the `mcp_tool_result` block. Anthropic released this support in beta on December 18, 2026, under the name images from MCP tools.